Suppose a project's `package.json` has scripts that call `npm install`, and you run them through pnpm 9, pnpm 10 or Yarn 1. Those tools, and others like them, pass the saved `allow-scripts` setting on to the scripts, and with npm 12.1 or later the installs can then fail with `EALLOWSCRIPTS`. That makes `allow-scripts` a poor way to repair a Claude Code install whose postinstall step npm 12 skipped. A local Claude Code install in `~/.claude/local` is also outside that fix. Both cases call for the native installer.